A compliance officer at a bank dreads onboarding questions that make him retype a company description and an escalation matrix that already exist as documents. The cold-start-interview skill in the `legal-builder-hub` plugin (anthropics/claude-for-legal) tells Claude to assume that the answer exists somewhere.

When a question concerns information that is probably written down, such as a company description, playbook, escalation matrix, style guide, handbook, jurisdiction list or matter portfolio, Claude is to prompt for a link or a paste before asking him to type it from memory. The default wording for anything longer than a sentence is "Paste a link or a doc, or give me the short version." The skill's reasoning is that an interviewer who makes people re-type what they have already written has failed the first job of an interviewer.